# Questions and answers: the GitLab team member experience with Claude for Work

These answers draw on Anthropic's Claude Enterprise case study on GitLab. The quotations come from Taylor McCaslin, product lead for AI and ML tech at GitLab.

**How satisfied were GitLab staff?**
In the initial pilot program, 98% of surveyed team members said they were satisfied or very satisfied with Claude for Work.

**Which qualities drew GitLab to the Claude Enterprise plan?**
The case study names Claude's advanced capabilities and its human-like communication style as influences on the decision; it does not specify a model version. McCaslin called the expanded context window (how much text the model can consider at once) "a game-changer," since it allowed extensive conversations while keeping the context of the entire chat.

**How did McCaslin describe the effect on people's work?**
McCaslin said: "Claude offers our team members a tool that feels like an extension of their work and expertise, allowing us to take on more complex tasks and deliver greater impact while ensuring GitLab's IP remains private and protected." IP here means intellectual property.

**Did people use Claude alone or together?**
Being able to share specific chats fostered a collaborative environment around AI use at GitLab. "There's a variety of people sharing links to chats to show the cool things they've done. The collaboration aspect is very powerful," McCaslin noted.